Every hour, a cron job at a property management firm pushes the same Claude instructions back into forty Slack channels. The developer built it because building managers kept rewording them by hand, and his scripted values vanished without warning.

He was seeing normal behavior for Claude Tag, which is Claude working as a teammate in Slack. A value written through the Claude Tag API (beta, Claude Enterprise organizations only) has no special protection. When a person later edits the same setting in claude.ai or Slack, the later change wins and replaces it.

Claude Tag read-only mode addresses the cause more directly than repeated overwriting, because it stops most manual changes. It doesn't stop all of them, so he shouldn't assume that the stored values always match his script. The same API can audit which settings apply and where each one comes from, which lets him keep checking for drift.